# The KMS key behind an EFS bucket on Amazon S3

Every S3 bucket used for customer-owned storage has a KMS key as its default encryption key, and that key encrypts what Anthropic writes to the bucket. Customer-owned storage is the Enterprise Frontier Safeguards (EFS) feature, in beta, that places a workspace's Sealed Safety Data in your own cloud account. The CloudFormation and Terraform setup files create the key for you. With your own tooling, you build it from the CloudFormation template.

To get the template, open the **Create in AWS** step of the Claude Console's **Connect storage** dialog and select **CloudFormation**. Then select **Your own tooling**, where you note the external ID and the role ARNs. The template's `${…}` placeholders take your own values, and the partition is `aws`. All settings should be copied, since **Test setup**, the Console's check, measures parts of your setup against the template.

The key is symmetric and single-region, has rotation on, and lives in the same AWS account and region as the bucket. Its policy, copied from the template, lets your account administer the key. It also allows Amazon S3 to call `kms:GenerateDataKey` for this account and this bucket, which S3 Inventory needs to deliver its daily reports.

How the bucket refers to the key matters. Default encryption has to name it by key ARN, and the test fails on an alias name, an alias ARN, or a bare key ID.

For the key itself, the test confirms only that Anthropic can use it through Amazon S3. The key's policy and settings such as rotation go unchecked. So do the S3 Inventory configurations and the bucket policy beyond the two statements that refuse other setups' roles. Compare those parts with the template yourself.